Four defaults keep a parser working when Claude Platform returns an enforcement value that it hasn't seen on a user profile, the record for one end customer. New values can appear because Anthropic can extend these fields, which describe its restrictions and bans. The defaults, and the fields that they belong to, are:

- `restricted` for `enforcement_status`
- `restriction` for `enforcement_actions[].type`
- `unspecified` for `enforcement_actions[].reason`
- `null` for `enforcement_actions[].action`

An unrecognized status therefore counts as neither `unrestricted` nor `banned`.